**Q: If we build all this around Claude and a new model comes out, don't we have to start over?**

No, according to Anthropic's guide "The AI investment firm." For Claude to apply senior people's methods across more names, deals and decisions, the guide says a firm needs four things: connected data, methods written as skills (instructions that Claude follows), evals (scored tests) that score the agent's work, and a memory of past work. All four belong to the firm, and teams refine them as they work. In the guide's words, "Each new model starts from everything the firm has built."